**The 60-second and 10-minute limits on Claude Code dictation**

Sixty seconds without a recognized word, or ten minutes of total recording, will end a voice recording in the Claude Code CLI even if the user never taps the key again. The user's own actions can end it too, since editing or sending the prompt halts the recording. These stopping conditions apply to tap mode, the dictation mode in which a single tap of `Space` (the default key) starts recording and no key stays held.